**The `cache_creation` object in Get Messages Usage Report**

`cache_creation` is a field of each result item returned by the Claude API's Get Messages Usage Report endpoint (`GET /v1/organizations/usage_report/messages`). It reports the input tokens used for cache creation as an object with two fields:

```json
"cache_creation": {
  "ephemeral_1h_input_tokens": 0,
  "ephemeral_5m_input_tokens": 0
}
```

The endpoint is part of the legacy Usage and Cost API, so new integrations should use `GET /v1/organizations/analytics/usage` in the Usage and Cost Analytics API.